**Q: Working with the browser SDK's SSE transport in the TypeScript Claude Agent SDK. Is there anything for reading the last sequence number or hooking into catch-up and delivery?**

Yes, provided you are on version 0.3.267 or later. That release of the TypeScript Claude Agent SDK added two functions to the browser SDK's SSE (server-sent events) transport:

```ts
getCcrEvent(query, message)
getSseLastSequenceNum(query)
```

The first takes the query and a message, and the second takes only the query. Alongside them came three SSE options: `fromSequenceNum`, `onCatchUpTruncated` and `onDeliveryUpdate`. All five additions belong to the browser SDK's SSE transport specifically, so look for them there.